Anthropic has not published `anthropic-thinking-prefix-mismatch`, a Claude API response header that explains why a replayed thinking block failed on a preserved-thinking model such as Claude Mythos 5.1. It could change or stop without notice. Only some responses have it: a portion of those reporting a dropped block, or a 400 when `prefix_mismatch_behavior` is `"error"`. Streamed responses can miss it, and a partner cloud's proxy is not guaranteed to pass it along. Read it when it is there, and keep all required logic independent of it.